**Can the gateway itself distribute the login keys?**

*Our Claude apps gateway already delivers Claude Code policy through `managed.policies[].cli`. It seems tidier to put `forceLoginMethod` and `forceLoginGatewayUrl` there than to touch every laptop. Any reason not to?*

That won't work, because the gateway's `managed.policies[].cli` block only reaches clients that are already connected. The login keys tell Claude Code where to sign in, so a machine that hasn't connected yet would never receive them that way. They belong in the managed settings file that you push to machines through MDM or place directly on disk.

There is a second reason to keep `forceLoginMethod` out of the gateway's `managed` block: if it or `forceLoginOrgUUID` appears there, some signed-in sessions exit at startup.